A Keycloak realm that has its scopes and agents configured is still not ready to serve a self-hosted Claude Managed Agents deployment. Keycloak doesn't check `typ`, `agent_id`, or `resource` in the workload authorization grants that the deployment signs, and the realm's setup makes up for those missing checks. One step remains before first use: running the tests for accepting grants, with the deployment operator's tests among them.